A volunteer reviewer at a nonprofit planned to look at a grant-writing skill that a coworker had offered to everyone in their Claude organization. By Monday it was no longer waiting, and no one remembers approving or rejecting it.

The administrator can check the Compliance API activity feed for a withdrawal:

```http
GET /v1/compliance/activities?activity_types[]=org_library_submission_withdrawn
```

An `org_library_submission_withdrawn` activity records that a pending submission to the organization library was withdrawn before any reviewer decided on it. The record includes `library_submission_id`, and `reason` says why the submission was withdrawn, with the values "requester", "source_removed" or "unspecified". The field `source_kind` shows whether the item had been submitted as a "plugin" or a "skill", or is "unspecified". The member's own skill or plugin is identified by `source_plugin_id`, and `source_plugin_version_id` gives the version that had been submitted.